### Approving bash calls without approving every file read

**Asked:** Java shop. I'd like a say before our Claude Managed Agents agent runs shell commands, but confirming each `read` would be tedious. Is confirmation a single agent-wide switch?

**Answered:** It can be set tool by tool. In Claude Managed Agents (beta), every entry in the `configs` array of the built-in toolset `agent_toolset_20260401` can carry a `permission_policy`. The policy decides how that tool's calls are handled:

- they run without confirmation,
- they require confirmation, or
- they go to the server, which evaluates each call.

So the `bash` entry can require confirmation while the `read` entry runs without it. Watch the spelling per SDK: Java and PHP call the field `permissionPolicy`, and C# and Go call it `PermissionPolicy`.